**When the parts of Swagger Contract Testing come into play**

Swagger Contract Testing is presented in the Claude marketplace as an expert assistant for PactFlow and Pact contract testing. Its stated range takes in OpenAPI spec parsing, the Drift CLI, Bi-Directional Contract Testing (BDCT), can-i-deploy, provider verification and consumer-driven contracts, and it includes specialized agents that review and generate pact tests. The page for the plugin is claude.com/marketplace/plugins/swagger-contract-testing. One way to study its contents is to ask what calls each part into use.

Some parts answer to a topic. The `pactflow` skill carries the same "expert assistant" description as the plugin itself, and it is meant to be used whenever the user mentions subjects such as PactFlow, Pact, contract testing, consumer-driven contracts, provider verification or can-i-deploy.

Other parts answer to a task. The two parser skills are for a user who wants to generate, write or scaffold Drift tests from a spec. They differ in input: `asyncapi-parser` takes AsyncAPI 3.x specs, and `openapi-parser` takes complex OpenAPI specs. Each generates Drift test cases from what it parses.

The hooks answer to events. `PostToolUse` runs after a tool call, while `SessionStart` runs at the start of a session. These are the plugin's two hooks.

A further component, Smartbear, is described by location: the listing says that it runs on the user's computer.